Live answers and the ability to act on orders, inventory, production and finance data in Infor applications, kept inside the user's own Infor permissions, are what one Claude marketplace plugin advertises. Its listing frames this as unlocking Claude for Infor apps with Velocity Suite. That plugin is Infor, published at claude.com/marketplace/plugins/infor.